**How do I run the onboarding skill in Anthropic's HR plugin? What goes after the command?**

Type the slash command `/onboarding` followed by the new hire's name and role. The skill, part of the `human-resources` plugin in Anthropic's anthropics/knowledge-work-plugins repository, documents its usage this way:

```
/onboarding $ARGUMENTS
```

`$ARGUMENTS` stands for whatever you type after the command. The argument hint in the skill's front matter says what that text should be:

```
argument-hint: "<new hire name and role>"
```

So you name the person who is starting and the position they are taking, and Claude generates an onboarding plan for that new team member.